Who supervises, and at what point a matter moves up to the supervising attorney, are the questions put to a legal aid or clinic user during IP practice onboarding. A government lawyer is instead asked about the chain of approval within the agency or office. Any restrictions on the practice come up for all of these users as well. This routing is written into the `cold-start-interview` skill, which sets up the practice profile for the ip-legal plugin in Anthropic's claude-for-legal repository.